Where does the work end up when a salesperson runs a HubSpot workflow from Claude, for example by logging a call or importing contacts and deals? It writes back to HubSpot. The claim comes from the listing at claude.com/marketplace/plugins/hubspot-sales, which applies it to everything done through the plugin described there. That plugin, which adds skills covering the full sales day, is HubSpot Sales.